Per-message effort availability on the Claude API has two parts, model and platform. The feature (beta `mid-conversation-output-config-2026-07-01`) changes effort through a `role: "system"` message with `content: []` and `output_config: {effort: ...}`. It is listed for these ten models:

- Claude Opus 5, Claude Opus 5.5, Claude Opus 5.6
- Claude Sonnet 5.5, Claude Sonnet 5.6
- Claude Fable 5.1, Claude Fable 5.2
- Claude Mythos 5.1, Claude Mythos 5.2
- Claude Haiku 5.5 with thinking on

A listed model is not sufficient by itself, since platform support has to be confirmed too.